**How much of our claude.ai project estate can the tagging API actually cover?**

*We've got a real mix after a few years: older projects full of chats, newer single-conversation ones, and plenty that people archived. I'm trying to size the job.*

All three groups are in scope. The Admin API project tag endpoints, in beta for eligible Claude Enterprise organizations, read and set tags (labels such as `cost_code`) on classic projects, which bundle chats, and on projects in the new projects experience, which are one ongoing conversation. Archived projects work like any other.

Some projects fall outside that coverage and return a `404` error. Deleted projects and projects protected with trusted devices are two examples. Other organizations' projects and projects that claude.ai creates for its own features behave the same way, and further cases are possible.